Years ago, a property-rental site wrote a detailed JSON Schema to check its listing form. Now a developer wants Claude to create listings from landlords' descriptions and plans to paste that schema in unchanged, so that the arguments are held to the same rules.

Strict tool use in the Claude API is the right feature, with one caution. A strict tool's `input_schema` uses standard JSON Schema format, so no new schema language is involved. However, limitations apply: only a subset of JSON Schema is supported, and an existing schema may contain more than that subset.

The developer should compare the listing schema against the JSON Schema limitations that Anthropic publishes, adjust anything outside them, and then set `"strict": true` at the top level of the tool definition. Inputs follow the schema when the stop reason is `tool_use`.